Two chores follow every draft that Hannah receives: reshaping it into her team's house format and rechecking each line, because she can't tell which parts are shaky. She leads customer success operations and reviews account summaries before they circulate.

Claude Cowork has a practice for each chore. For format, Hannah drops an example she likes, such as a past summary, into the working folder that Cowork reads from. Cowork matches its structure and voice. For review, she adds one instruction to the prompt:

```
flag anything you're not confident about
```

The flags tell her where to look first when she goes through the draft. Both steps attach to her usual request for a red, yellow or green account health summary, one as a file in the folder and the other as a line in the prompt.